Finding the right guide for a Zoom integration task is the job of a list of links, each paired with a one-line description of the task, that point into a `use-cases/` folder holding files such as `use-cases/meeting-bots.md`. That list is the "Complete Use-Case Index". It sits inside `zoom-general`, a background reference skill in the Zoom plugin for Claude, which is kept under `partner-built/` in the anthropics/knowledge-work-plugins repository on GitHub.